A maintainer inherits an open-source project whose assistant instructions were written long ago. She suspects some lines mention scripts that were deleted, and she has started checking each reference by hand in a spreadsheet.

Claude Code has a command for this job. Inside a session she runs:

```text
/doctor prompt-audit
```

Claude then checks her instruction files, such as CLAUDE.md, for problems including instructions written for older models, references to files or commands that don't exist, and files that contradict each other. The output is a report of findings with proposed edits. Her files stay unchanged until she asks Claude to apply the edits, so she can read the report first. The command requires Claude Code v2.1.283 or later and is unavailable while the bundled `/claude-api` skill is turned off.